**Putting a list or structured value into a profile for Claude Desktop on 3P**

To give Claude Desktop on third-party (3P) a list or a structured value through a profile or registry policy, write the JSON and store it as a string. A list of model names looks like `["claude-sonnet-5","claude-opus-5"]`, and a list of allowed enum values looks like `["userPrompts","toolDetails"]`. A mapping from names to values takes the form `{"X-Org-Id":"team1"}`. Some keys expect an object with specific fields from their reference entry, as `inferenceIdpOidc` does, while an array of objects is the type used by `managedMcpServers`.